Spend caps by user, by team and by organization are one way to control AI costs, and centrally enforced model access rules are another. Both appear among the cost-control best practices in a technical webinar intended for teams running Claude Code at scale. That webinar, available on demand on claude.com, is "How to control costs and show ROI for Claude Code on Google Cloud".